**Checking `CLAUDE_CODE_USE_BEDROCK` and `CLAUDE_CODE_USE_VERTEX` in a session**

This `env` command shows whether provider variables reached a Claude Code self-hosted session. Start a session in the environment and ask Claude to run it, because your own shell on the host is a different process:

```bash
env | grep -E 'CLAUDE_CODE_USE_(BEDROCK|VERTEX)'
```

A line setting `CLAUDE_CODE_USE_BEDROCK` (Amazon Bedrock) or `CLAUDE_CODE_USE_VERTEX` (Google Cloud's Agent Platform) to `1` means the variable arrived. If both appear, Claude Code uses Amazon Bedrock, and no output means neither reached the session. The command shows configuration, not traffic. Self-hosted environments are in public beta on Team and Enterprise plans.